**Which variant holds a given tool's output in a beta Claude reply (C#)**

Output from web search arrives in the `WebSearchToolResult` variant, and web fetch uses `WebFetchToolResult`. The advisor tool has `AdvisorToolResult`, and tool search has `ToolSearchToolResult`. Code execution has three variants, `CodeExecutionToolResult`, `BashCodeExecutionToolResult` and `TextEditorCodeExecutionToolResult`. MCP activity appears as `McpToolUse`, `McpToolResult` or `McpToolListing`, while calls appear as `ToolUse` or `ServerToolUse`. All of these belong to the 18 `TryPick*` variants of `BetaContentBlock`, the union for beta response blocks in the Anthropic C# SDK.

```csharp
// Method name = TryPick + variant name
block.TryPickToolUse(out BetaToolUseBlock? tu);
```